An `environment_variable` vault credential conceals an API key's value from a Claude Managed Agents (beta) agent, but it does not reduce what the key can do. Requests that carry the placeholder are sent with the real key, so every action the key permits is open to the agent. Grant the key only the permissions the agent needs for its work. Extra permissions raise the potential damage if the agent behaves unexpectedly.